Pair Team says it is "building the safety net of the future," in the words of its CEO, Neil Batlivala, quoted on Anthropic's healthcare solutions page. He said Claude is accelerating how Pair Team designs and ships software across healthcare and public assistance, and is shaping its architecture toward fully autonomous agents. According to Batlivala, that is what allows the company to scale high-quality care management to millions who have historically been left out.